The developer of a board game rules bot uploads every rulebook again each Monday, on the guess that old uploads vanish after a few days. The weekly job leaves behind many duplicate copies.

That job is unnecessary with the Claude Files API, which holds uploaded files for use in Messages API requests. A file persists until one of two things happens: it is deleted, or it reaches its expiry. The expiry is optional and is set at upload with `expires_in_seconds`. A rulebook uploaded without that parameter stays available under the same `file_id` until someone deletes it.

The bot can therefore upload each rulebook once and save its ID. The duplicates persist as well, so they need to be removed explicitly. In the Anthropic Python SDK 0.124.0 or later, the call takes the file's ID:

```python
import anthropic

client = anthropic.Anthropic()
client.files.delete("file_011CNha8iCJcU1wXNR6q4V8w")
```